The regulatory-legal plugin's `policy-diff` skill, published in Anthropic's claude-for-legal repository, calls out separately any regulatory requirement that matches no existing policy. Such a requirement goes under the heading "New policy needed" with three options: draft a new policy, add a section to a related one, or decide that no policy is needed. The template is:

```markdown
### New policy needed

Requirement [N]: [requirement]

No existing policy covers this. Options:
- Draft new policy (suggested owner: [whoever owns the closest topic])
- Add to existing [related policy] as a new section
- Determine this doesn't need a policy (one-off compliance, not ongoing)
```